**I'd like a second pair of eyes on a change before I commit, but my Claude Code session has been running for hours and already "agrees" with everything it wrote. Is there a fresh reviewer? And will it start rewriting my files?**

Yes, there is one:

```
/code-review
```

A long session carries everything it has read and decided, and that history is what you don't want in a reviewer. Claude Code's `/code-review` command reviews the change in a clean context, with none of your session's history, and reports what it finds.

Your files are left alone: it edits nothing unless you ask it to. You read the findings first and then decide which ones to have fixed.